# Reference card: where each kind of data is stored in self-hosted Claude Managed Agents

A self-hosted Claude Managed Agents deployment, in which you operate the server, database, and sandboxes, spreads its data over several stores. Configuration determines which ones exist.

| Data | Location | Condition |
| --- | --- | --- |
| Agents, sessions, session history | Your database | A database is set up |
| Agents, sessions, session history | Server memory, erased by a restart | No database is set up (the default) |
| Secret of a new vault credential | Your secret manager | A secret manager is configured |
| Secret stored before the secret manager was configured | Your database | It stays where it was |
| File contents | Your file store | The Files API is turned on |
| File name, size, and owner | Your database | The Files API is turned on |
| Log, traces, metrics | Your log pipeline, collector, and tracing backend | The server retains none of them |

## Reading the table

The second row describes an unconfigured server. It works, but every agent and session that it holds is gone after a restart.

A vault credential is a credential that the server stores, and its secret is the sensitive value. Adding a secret manager changes the destination for new credentials only. A deployment that created credentials both before and after the change has secrets in two places.

The file store is either a bucket or a directory. One file is therefore split: the contents are in the store, and the descriptive fields are in the database.

In the last row, the server has no part in retention. It keeps no log files and stores neither traces nor metrics, so the systems that receive them decide how long they last.